A data analyst reviewing a monthly adoption dashboard worries that the number of Claude Code sessions is inflated, since adding daily unique counts together usually double-counts.

The figure comes from `claude_code_metrics.core_metrics.distinct_session_count` in the Claude API's beta List User Activity endpoint, `GET /v1/organizations/analytics/users`. The endpoint is available on a Claude Enterprise plan and needs an API key with the `read:analytics` scope. The field is the number of distinct Claude Code sessions, and its type is number or null, so the dashboard code has to handle a null value.

On aggregated rows, and in date-range mode (a request with `starting_date`), the value is the sum of per-day distinct counts. A session essentially never spans a UTC day, so that sum is in practice the true distinct count. The analyst can report the monthly figure without building a separate deduplication step.